A freelance developer named Tobias takes over a client's messy project and needs two things done: the repository tidied up, and later a complete small application built on top of it. He doesn't want one tool for moving files and a separate one for running commands.

According to its Claude marketplace listing, Desktop Commander combines both sides. It pairs local filesystem access with full terminal control, and it handles technical tasks that the user states in natural language. The listing puts the range of work at everything from organizing repositories to creating complete applications, which covers both of Tobias's jobs. He adds the extension from its marketplace page with "Add to Claude" and then describes each task to Claude in plain words.